The pair `mail.username` and `mail.password` holds the credentials that a self-hosted Claude Managed Agents server uses to sign in to its SMTP server. The username has no default, and its environment variable is `CMA_MAIL__USERNAME`. The password is environment-only and is set as `CMA_MAIL__PASSWORD`. Set both values or set neither. When only one is present, the server can't send email, and in some cases it also doesn't start.